**The `/employment-legal:log-leave` command**

`/employment-legal:log-leave` invokes the log-leave skill of Anthropic's employment-legal plugin, which adds an employee's leave to a register for deadline tracking. It can be run alone:

```
/employment-legal:log-leave
```

It can also be followed by a description of the leave covering the employee or role, leave type, jurisdiction and start date:

```
/employment-legal:log-leave
Sarah (Sr. Engineer, works in California) just started FMLA today for a
serious health condition. Intermittent. No designation sent yet.
```